Elif's team runs a long-lived indexing daemon, and their assistant reaches it through a Unix domain socket instead of starting it as a child process. She is about to design a length-prefixed message format for the link.

She does not need a new format. The stdio transport of the Model Context Protocol (MCP), specification version 2026-07-28, uses one newline-delimited JSON-RPC message per line over a reliable bidirectional byte stream. That wire format works unchanged over Unix domain sockets, TCP connections, or any similar channel. Custom MCP transports built on such streams SHOULD reuse the stdio framing and its message rules.

What Elif still has to work out are the parts that depend on a subprocess. Four of them need equivalents suited to her socket: launching the server, logging through `stderr`, shutting down by closing the stream, and restarting the process.